`computer_20251124` does not lock an integration in place. On Claude Platform, code built on that Computer Use tool can move to `computer_toolset_20260801` by following documented migration steps. The destination is a toolset, meaning that it consists of member tools, and its setup covers configs, batch actions and `toolset_name` on results.